Setting `type: "github_repository"` on an entry in a session's `resources` tells Claude Managed Agents (beta) to clone that GitHub repository into the session container. Cloning is part of initialization, so the files are already on disk when the agent begins execution. From that point the agent handles the checkout like any local working copy: it reads and edits files, and it runs `git` through the `bash` tool to commit and push its changes.

```ts
resources: [
  {
    type: 'github_repository',
    url: 'https://github.com/owner/repo',
    authorization_token: process.env.GITHUB_TOKEN,
  },
],
```

The snippet is the TypeScript shape passed to `client.beta.sessions.create()`.